Only 44% of ransomware attacks across the industry are stopped before files are encrypted, according to a Claude customer case study. The same document reports a rate more than twice as high at one company: 99.96% containment before any file encryption took place. That company is eSentire, the managed detection and response provider, which reached the figure with Claude running autonomous investigations inside its Atlas platform.